**I ran the contract import after our deal closed, and one group came back set apart with a warning to call the counterparties right away. Why is the integration-management skill so insistent about those?**

Those are Tier 3 contracts, the ones with change of control (CoC) provisions, where the close triggers a termination or consent right for the counterparty. The integration-management skill, from the corporate-legal plugin in Anthropic's claude-for-legal repository, tells Claude to show this tier separately and prominently.

Timing is the reason. A change of control clause may already have triggered on the close date, which means the counterparty could hold a right to terminate that is running at this moment. The tier's output line reads: "ACTION REQUIRED: contact counterparty immediately — CoC may already be triggered".